**Q: The Automations.app PPC plugin shows a "Verified" badge in the Claude marketplace. That means Anthropic checked who the developer is, right?**

That's right. PPC & Paid Media Skills - Automations.app has the Verified developer tier, and the marketplace explains the tier this way: "Verified plugins come from developers whose identity Anthropic has verified." The developer in this case is Automations.app, which made the plugin. The stated meaning of the badge concerns the developer's identity. If you're browsing for it by category, the PPC & Paid Media Skills plugin is filed under two: Marketing and APIs. It contains 12 agent skills for PPC and paid media.